**Step 3 of Intake & Assessment: Extract Clinical Data**

Step 3 of the Intake & Assessment subskill, part of the Prior Authorization Review skill in anthropics/healthcare, directs Claude to parse the submitted clinical documentation into seven categories:

- Chief complaint, the primary reason for the service
- Diagnoses, with severity
- Clinical findings: labs, imaging and exam findings, with dates
- Prior treatments: therapies tried, dates and outcomes
- Severity indicators: symptoms, functional limitations and progression
- Medical history, including comorbidities
- Provider assessment: clinical reasoning and justification